When Claude API calls are being timed, retries are best kept out of the measured interval. The Claude Cookbook's latency optimization notebook handles this by leaving retries to its own timing function, which repeats a call outside the timing, and by switching off the retries built into the Anthropic Python SDK. The switch is the `max_retries` argument on the client, set to zero:

```python
import anthropic

client = anthropic.Anthropic(max_retries=0)
```